**The `.env` file for tau2-bench**

`.env` holds the API key for tau2-bench in Anthropic's "Picking the Right Model" workshop. The workshop's τ-bench setup guide creates it from the example file in the cloned repository:

```bash
cp .env.example .env
```

Next, open `.env` and replace `<your_key_here>` on the `ANTHROPIC_API_KEY=` line with the real key. The lines for OpenAI, ElevenLabs, Deepgram and OpenRouter can be left unchanged, because the workshop does not use them.